Tomasz manages internal tools at an architecture studio. A partner asks him what kinds of things staff made with Claude last Tuesday, and whether they shared them or kept them private. Before he designs the table, he has to know what a single record stands for.

The relevant object in the Claude API's beta organization Analytics API is `BetaAnalyticsArtifactActivity`. One such object describes artifact-creation activity for one bucket on a given day. The bucket is defined by a pair of values, `artifact_type` and `is_shared`: the first gives the type of artifact, and the second separates shared artifacts from private ones.

A record is therefore a daily bucket and not an individual artifact. Tomasz lays out his table for Tuesday with one row per (`artifact_type`, `is_shared`) pair, so shared and private artifacts of one type sit in different rows.